Claude's map of a physics syllabus marks Week 9 as flexible, and the teacher is about to move it. Then she remembers that her Week 10 problem set assumes that material. This is the check that Claude's syllabus dependency graph calls for. The graph tags weeks as locked or flexible, and those tags are Claude's own reading, based on standard textbook orderings and prerequisite logic. A week marked flexible may have a hidden dependency specific to the course, such as a concept built on in discussion or a problem set that assumes it. Before reordering, she goes through the flexible weeks and notes where she would tag them differently. In those spots her course-specific knowledge beats the generic read.